**Q: Do open source licenses hold up the same way everywhere? Does `/oss-review` address that?**

A: The memo from the `/oss-review` skill in Anthropic's claude-for-legal ip-legal plugin includes a jurisdiction note saying that enforceability varies. It gives three examples. AGPL's network trigger, which extends source disclosure to network use, has not been broadly tested in court. GPL-3.0's patent clause reads differently under US versus EU patent law. Dedications to the public domain are not universally recognized. The memo should also state the governing-law choice for any downstream distribution, such as vendor agreements incorporating the code, and flag jurisdictions that the team's practice profile marks as escalate.